**New admin here. How do I check programmatically who's allowed to use Claude Tag in our Slack?**

Call the Compliance API endpoint for effective organization settings, `GET /v1/compliance/organizations/{organization_id}/settings`, and find the string setting named `claude_in_slack_access_mode`. It reports who can use Claude Tag, with one of three modes:

- `open`: anyone in a connected workspace, such as Slack.
- `require_linked`: members who have linked their Claude account.
- `require_permission`: members whose role allows it.

The response shows the enforced organization-level state, which can differ from what is configured in the admin console. It doesn't reflect limits that come from an individual member's role, so under `require_permission` this call tells you that role decides access without telling you which members qualify.